**Q: I came across `CLAUDE_CODE_ENABLE_SDK_FILE_CHECKPOINTING` while debugging. I figured Claude Code always sets it in the background. Is that right?**

It isn't always set. The Claude Agent SDK sets `CLAUDE_CODE_ENABLE_SDK_FILE_CHECKPOINTING` internally under one condition: `enable_file_checkpointing` (Python) or `enableFileCheckpointing` (TypeScript) is enabled on the session that performs the rewind, meaning the one restoring files to a checkpoint. The bare Claude Code CLI never sets it.

This explains the "File rewinding is not enabled" error. An SDK session without the option, even a resumed one, doesn't get the variable, and neither does plain `claude -p` with `--rewind-files`. In the SDK, enable the option on the rewinding session. With the bare CLI, set the variable to `true` yourself on the command.